MuuMuu Domain, the Claude marketplace plugin by GMO Pepabo, has four tools for finding and buying domains: `search-domains`, `quote-domain-purchase`, `purchase-domain` and `get-domain-purchase-status`. A purchase started through the plugin does not charge a card from the conversation, because the connector returns a secure checkout link that the user completes on muumuu-domain.com.